# Design note: MCP tunnel pods in a restricted Kubernetes cluster

**Context.** We run the Claude Enterprise MCP tunnel stack from its Helm chart. The cluster has tainted nodes set aside for this workload, and it denies egress (outbound connections) by default.

**Scheduling.** We set `tolerations` so that the chart's pods can run on the tainted nodes. We also set `nodeSelector`, which keeps the pods on those nodes.

**Egress for the tunnel pods.** We turn on the chart's egress policy:

```yaml
networkPolicy:
  egress:
    enabled: true
```

This policy does something only where the cluster's network plugin enforces NetworkPolicy, so we confirm enforcement before relying on it.

**Listing MCP servers.** When `networkPolicy.egress.mcpServers` is empty, the tunnel pods can reach every pod in the release's namespace. That default disappears with the first entry. We route to two servers in the release's namespace and one elsewhere. The outside server needs an entry, so all three must be listed.

**Egress for the chart's other pods.** Under default-deny egress, these rules are ours to write. We select the pods by their `app.kubernetes.io/component` label:

| Label value | Allowed connections |
| --- | --- |
| `setup` | DNS; the Kubernetes API server; `api.anthropic.com` on port 443, or a forward proxy in its place |
| `cert-renew` | DNS; the Kubernetes API server |

We have no forward proxy, so the `setup` rule allows `api.anthropic.com` on port 443. The `cert-renew` rule has no entry for that host.

**Rollout.** The install is already running, so we apply the change after editing `values.yaml`.